Wrong numbers can sit in a workbook that shows no errors at all: a range that is off by one, or a reference aimed at the wrong row, still calculates without complaint. Writing just 2–3 formulas and confirming they return the expected values, before filling a whole grid, is the recommended check. The advice comes from Anthropic's xlsx skill in the anthropics/skills repository, which notes that a green result from `recalc.py` shows only that formulas evaluate.